Six components divide up the work of running a Subbly store through an AI assistant. Storefront code belongs to `subbly-cart-and-checkout`, what the store sells to `subbly-catalog`, discount codes to `subbly-coupons`, customers, orders and billing to `subbly-customers-and-orders`, and business questions to `subbly-store-insights`. A component named simply `subbly` is where any task begins. All six are shown as included in Subbly Ecommerce Toolkit, a plugin in the Claude marketplace.